**Where do I start with 403 `user_profile_billing_not_authorized`? The body gives me nothing to go on.**

Start with your own request. In Claude Platform OAuth linked billing (beta), this code means that no connection (the record tying a customer's Claude organization to one of your user profiles) lets the request bill the profile it names, and the response omits the reason. Verify two things:

- The request names the user profile that this customer linked.
- It authenticates as the operator service account of the app they linked through, or with that connection's access token.

A service account from another of your apps is refused if the customer hasn't linked through that app. When the request is at fault, correct it; a new connection won't help.